# Troubleshooting: a Claude Code mod draws something other than expected

A mod's elements don't look the same in every app that runs Claude Code. These entries cover three symptoms.

## The pane opens with nothing in it

**Likely cause:** the pane returns only an `Svg` element and Claude Code is running in the terminal. `Svg` draws an SVG document, passed as markup in its `source` prop, in the Desktop app and the VS Code extension. A terminal pane whose whole content is an `Svg` comes up empty.

**Fix:** in the `ui.render` hook, read `e.surface` on the event and return a different element tree for the terminal, such as a `Text` element that states what the picture shows.

## A field with `rows: 4` shows one line

```javascript
const noop = () => {}

Input({ key: 'note', label: 'Note', placeholder: 'Write a note', rows: 4, onSubmit: noop })
```

**Likely causes:** there are two to check.

- Claude Code is older than v2.1.301, the first version that supports `rows`. Earlier versions keep the `Input` at one line.
- The mod is running in the VS Code extension, where the field holds one line. The terminal and the Desktop app are the apps that draw the rows.

Also confirm that the value is 2 or more, which is what makes an `Input` hold several lines.

## The colors in a grid differ from the hex values in the code

**Likely cause:** the grid is a `Raster`, the element that draws colored character cells in the terminal. It rounds every color to a smaller palette, so a cell given `0x2e7d32` appears as `#337733`. This is how the element works, and the color values in the mod aren't wrong.